**I'm new to this and can't remember the options for Remote Control's server mode. Is there a built-in list? A colleague said it only shows an error unless you're logged in.**

There is one. This command prints the `remote-control` flags in your terminal:

```bash
claude remote-control --help
```

Your colleague is remembering older behavior. Before Claude Code v2.1.302, running it without an eligible sign-in returned an error instead of the flag list. That history concerns the help output only. Starting the server with `claude remote-control` still needs an eligible login through claude.ai, which you get by running `claude` and using `/login`; without one, the command exits with an error.